**Q: My teammate says contextual embeddings cost too much because the whole document goes to Claude with every single chunk. Are there real numbers on this?**

There are, and prompt caching cut the bill considerably. Contextual embeddings have Claude write a short context for each chunk, using the full document, before the chunk is embedded. In the Claude Cookbook contextual retrieval guide's run (September 13, 2024), 737 chunks from 9 codebases were contextualized. Of all input tokens, 61.83% (about 2.27 million) were read from the prompt cache. The guide estimated input cost at about $2.85 with caching against about $9.20 without it, a 69% saving. Those figures describe that one run, and the cache hit rate depends on how many chunks each document contains.